**Two of our services use Claude Haiku 4.5 on Bedrock under two differently spelled model strings. Which spelling does Claude Platform on AWS want?**

Neither of them. Model IDs have to be rewritten when you migrate from Amazon Bedrock, and both of your strings end up as the same short ID:

| Where | Model ID for Claude Haiku 4.5 |
| --- | --- |
| Amazon Bedrock (`bedrock-mantle`) | `anthropic.claude-haiku-4-5` |
| Amazon Bedrock (`bedrock-runtime`) | `anthropic.claude-haiku-4-5-20251001-v1:0`, with a `us.` or `global.` inference profile prefix |
| Claude Platform on AWS | `claude-haiku-4-5` |

For this model, the `anthropic.` prefix disappears in both cases. The `bedrock-runtime` form additionally loses its `us.` or `global.` inference profile prefix and its `-20251001-v1:0` ending. Set `model` to `claude-haiku-4-5` in both services.